**Stopping PagerDuty from creating incidents for a service for a while**

To keep a PagerDuty service from generating incidents between a `start_time` and an `end_time`, list it as a `service_reference` in a request that also carries a `description`:

```
{"maintenance_window":{"type":"maintenance_window","start_time","end_time","description","services":[{"id","type":"service_reference"}]}}
```

The object this creates is a maintenance window, and the body is sent to `POST /maintenance_windows`. Later changes or removal go through `GET/PUT/DELETE /maintenance_windows/{id}`. Anthropic's claude-tag-plugins repository describes this in the endpoint reference of its pagerduty-api skill.